**Do screenshots matter for caching with computer use?**

*I'm new to the computer use tool on the Claude API. My first requests have no screenshots, and later ones do. Could that change what gets cached?*

It can. With computer use, whether screenshots are present in the conversation affects the messages cache, the part of the prompt cache that holds your conversation history. This follows a general rule: going from no images to images, or from images to none, invalidates the messages cache.

The prompt cache is ordered `tools` → `system` → `messages`, and invalidation runs forward from the level that changed. Since messages come last, a change in screenshot presence leaves the cached tool definitions and system prompt intact.